Writing off a cheap model-and-effort pairing for good after one failed eval can cost a Claude app a real saving. The failure may have come from the old prompt. A measured migration showed it: with the model held fixed and the prompt cleaned up from transcripts, the mid tier at low effort moved from 0.64 to 0.98. For this reason a cost-reduction search treats the verdicts of its model × effort walk on cheaper cells as expired whenever the prompt is changed.